The hook-development skill in Anthropic's plugin-dev toolkit lists external resources for authors of Claude Code hooks, the automation scripts that respond to Claude Code events. For official documentation it links to https://docs.claude.com/en/docs/claude-code/hooks. For examples of hooks it directs readers to the security-guidance plugin in the marketplace.